Two things about a data story made with the Zebra BI plugin for Claude can be matched to a brand: its appearance and its narrative voice. On the appearance side, the brand dresses the PDF, the PowerPoint deck and the Excel workbook that surround the Zebra BI charts. Both the brand and the voice are set through the skill called story-brand.